For high-volume, latency-sensitive work such as classification, routing or extraction, developers often just ask for something "fast" or "cheap". On the Claude API those words point to Claude Haiku 5.5. The same model is meant by a bare "haiku" and by "latest haiku" or "newest haiku", and its identifier is `claude-haiku-5-5`.